**The Terraform quickstart agent has web search and web fetch disabled. Can I flip them back on?** *It seems a waste to leave them off.*

Not usefully, unless the network settings change too. The quickstart's Claude Managed Agents environment uses limited networking, and that limit covers the web search and web fetch tools as well. Because no `allowed_hosts` are set, those tools would come back with no search results and no pages. That is why the `anthropic_beta_agent` resource in the Anthropic Terraform provider (in beta) switches both off inside the built-in toolset:

```hcl
tools = [
  {
    agent_toolset_20260401 = {
      configs = [
        { web_search = { enabled = false } },
        { web_fetch = { enabled = false } },
      ]
    }
  },
]
```

Keep them disabled for as long as the environment has limited networking with no `allowed_hosts`.